On most mornings a school administrator only cares about what happened since yesterday. On Fridays he wants to look back over the whole week before writing to staff. He asks how to set the period that his activity summary covers.

The digest command of Anthropic's Enterprise Search plugin, which summarizes recent activity across connected tools, takes its time window from a flag. Its argument hint is:

```
[--daily | --weekly | --since <date>]
```

The `--daily` flag covers the last 24 hours, and it is the default when no flag is given. The administrator's morning run therefore needs no argument at all. The `--weekly` flag covers the last 7 days, which fits his Friday review. For any other starting point, `--since` followed by a date sets a custom range.